A biology teacher has drafted a message to Claude that reads, "Please review my syllabus." What he really wants is a picture of where he can swap units around. Wording shapes what Claude returns, and the phrase that gets a graph is "which topics depend on which." It works because it asks for structure, meaning the links between topics, and a graph is the form that shows where the flexibility in a sequence lies. He rewrites the message as "Map out which topics depend on which, and show me where I have flexibility," then attaches the syllabus. Claude draws the course in the chat with locked weeks in one color and movable weeks in another.